Marek built an agent with the Agent SDK that starts a long integration test suite in the background and keeps working on other things. The suite keeps hitting its time limit before it finishes. He has been splitting it into chunks, because he doesn't want ordinary commands to wait longer when one of them hangs.

Claude Code 2.1.336, released December 3, 2026, added an environment variable for this case: `BASH_DEFAULT_BACKGROUND_TIMEOUT_MS`. It lengthens the default time limit of background shell commands in Agent SDK sessions and in cloud sessions.

Foreground timeouts are left alone, which is what Marek wanted. He sets `BASH_DEFAULT_BACKGROUND_TIMEOUT_MS` to a value long enough for the whole suite. The background run gets the longer default limit, while commands that run in the foreground keep the timeout they had.